**Suppose one agent launches a huge background job on our self-hosted Claude Managed Agents server. Will its swarm of helpers use up the slots that everyone else's sessions need?**

They won't use up those slots. The helpers are workflow agents: agents started by a script that your agent wrote with dynamic workflows, a beta feature. With `scheduler.max_concurrent_turns` at its default, each server runs up to 128 workflow agents at once, and that is on top of its 128 other turns. The allowance for other turns stays intact.

The extra work still needs hardware. When your runs often approach 128 workflow agents, give each server 4 vCPUs and 8 GiB of memory, plus 1 GiB if you use the Files API.